`enabled_events` is the array on an organization webhook endpoint that names the event types delivered to it. In the Claude API (beta) there are seven possible types, among them `external_key.failed`, `external_key.recovered` and `external_storage.failed`. The field is returned on each `BetaOrganizationWebhookEndpoint` object from `GET /v1/organizations/webhooks`, which must be called with `anthropic-beta: webhooks-2026-10-07`. In this excerpt, one event type is delivered:

```json
{
  "enabled_events": [
    "external_key.failed"
  ]
}
```